**Counting tokens on Vertex with the Python SDK**

Developers who reach Claude through Google Vertex could count tokens with the Vertex client of the Anthropic Python SDK from 2024-12-17, the release date of version 0.41.0. That was about six weeks after the feature first entered the SDK: version 0.38.0, published on 2024-11-01, had introduced message token counting.